**Q: I'm new to Claude Academy and noticed both "Ask Claude" and "Chat with Claude." Aren't those just the same thing with two names?**

They do different jobs. Ask Claude is for a question about the material you're learning. Claude bases its answer on Academy lessons and includes links to courses, tutorials, and use cases. Chat with Claude is for direction: it gives you suggestions for what to learn next.

If a concept in a lesson confuses you, use Ask Claude. If you've finished a course and aren't sure where to go from there, use Chat with Claude. On Team and Enterprise plans, both need the Claude in Academy organization setting to be on, and you need an eligible seat. On Free, Pro, and Max plans, no admin has to enable them.